**`claude --cloud` under the unified HIPAA configuration**

`claude --cloud` refuses to upload a local repository in a Claude Enterprise organization that has the unified HIPAA configuration applied, and it keeps refusing after an Owner turns Claude Code cloud sessions on. Uploading a local repository is off. The alternative is to start the session from GitHub. The developer connects GitHub if they haven't already, which needs an Owner to turn GitHub on, then has the Claude GitHub App installed on the repository and pushes the branch.